Two minutes after Grace gave a new copywriter's team access to Cowork, he messaged her that it was still greyed out. She manages Claude Enterprise for an advertising agency, and her instinct was to undo the change and apply it again.

Waiting is the better first step. Role changes on Claude Enterprise may take up to 15 minutes to take effect across the platform, and members may need to refresh their browser to see updated access. Grace should ask the copywriter to give it a quarter of an hour and then reload the page.

If the feature remains unavailable afterwards, she can select "View effective role" from the "⋮" menu on his row in Organization settings > Members to see what his roles grant. The feature must also be on at the organization level, since both settings are required.